Trying ultracode (Claude planning a workflow for each substantive task) for a single Claude Code session takes no settings edit: run `/effort ultracode`, or use the `--effort ultracode` flag, which also puts that session at `xhigh` effort. For the reverse, `/effort ultracode off` disables it for one session even though your settings enable it; this form needs v2.1.284 or later. None of these choices is saved, since Claude Code only reads the `ultracode` key and never writes to it.